# Five mistaken assumptions about Claude Tag Activity Feed events

Claude Tag changes are recorded in the Activity Feed while the Compliance API is on. The Claude Tag API is in beta and limited to Claude Enterprise organizations. Each assumption below sounds reasonable and is wrong.

**"A credential event shows the paths the credential covers."** Neither credential events nor rule events carry the text of a path prefix or path pattern. Secrets are absent from them as well.

**"Every new secret is logged as an update or a rotation."** An `mcp_oauth` credential breaks this pattern. When a sign-in replaces its secret, the feed reports one credential created and another deleted.

**"One changed setting means one name in `updated_fields`."** A change to `reply_mode` on a Slack channel or workspace always adds a pair of names to `ccr_agent_updated`: `self_sleep` and `wake_level`. Counting names overstates how many settings changed.

**"`repos_truncated` covers every repository list."** In a `github_access_changes` item of a Bundle update, that flag applies to write access changes only. Read-only changes are listed by GitHub ID in `read_only_repo_ids_added` and `read_only_repo_ids_removed`, and `read_only_repo_ids_truncated` is `true` when a long list of them was cut.

**"A channel that is already set up never shows `is_virtual`."** That name is not a setting. It marks that nobody had stored a setting or attached a Bundle there before your API request. A channel that had no settings at setup gets it, for example one set up by Claude's first use, by a person adding Claude, or by the API. So does a workspace in which Claude was never used, unless connecting its Enterprise Grid set it up.